`allowed_domains` (or `blocked_domains`) is a Claude Managed Agents setting placed on the `web_search` and `web_fetch` entries of the toolset's `configs`, and it limits what those web tools can reach. It is one of two separate controls. The other is the environment's `networking: limited` with `allowed_hosts` (plus `allow_mcp_servers` / `allow_package_managers`), which limits what the sandbox itself, meaning bash, curl and SDKs, can reach. Environment networking does not govern the web tools. Anthropic's launch-your-agent skill says restricting an agent to specific sites or APIs usually takes both.